**Q: Payment links in the Cashfree connector for Claude: which tools?**

Four of the tools on the Cashfree connector's Claude marketplace listing concern payment links:

- create_payment_link
- cancel_payment_link
- fetch_payment_link_details
- get_orders_for_a_payment_link

Going by their names, they cover creating a link, cancelling one, fetching a link's details and getting the orders for a link. The listing gives the tool names only, without parameters or descriptions. Payment links are also among the kinds of merchant dashboard data that the listing says Claude can access once it is connected with Cashfree.